**Telling who invoked a browser tool call**

A browser tool call in the Claude Messages API can come straight from the model or from a server tool acting on the model's behalf. The tool-use block for the call records which of the two parties it was. Blocks for tools including `read_network` and `right_click` hold this information in the `caller` field, which has the type `ToolUseCaller`.

```
BrowserRightClickToolUseBlock
  caller: ToolUseCaller
    Which party invoked the tool call: the model directly, or a server tool on its behalf.
```